**Q: I started a `/loop` in Claude Code and it keeps waking up. How do I stop the next wakeup, and how do I recognize one in the conversation?**

Press Esc. Claude Code 2.1.113 (April 17, 2026) improved the `/loop` command so that pressing Esc cancels pending wakeups, the ones that haven't fired yet.

The same release gave wakeups a clearer label. They began displaying with this text:

```text
Claude resuming /loop wakeup
```

That line marks the point where Claude is resuming because of the loop. Both the Esc behavior and the label arrived together in version 2.1.113.